A product manager at a logistics company wants her team to ask Claude about their code from inside Slack. She has two questions: is the feature still a beta, and can Claude be allowed to look at a repository without changing anything in it?

The feature is Claude Tag, and the Claude Code changelog answers both. Version 2.1.345 changed Claude Tag in Slack from beta to generally available on Team and Enterprise plans. Her company is on a Team plan, so the change covers it.

The second answer came earlier. Version 2.1.341 added a read-only level for github.com repositories in Claude Tag's admin settings. When an admin gives a repository that level, Claude can read it from Slack but can't push to it or comment on it.